**Recognizing a completed vault credential deletion**

Status code 200 together with a three-field JSON body like the following means that a credential was deleted from its vault:

```json
{"id": "vcrd_011CZkZEMt8gZan2iYPQfSkw", "type": "vault_credential_deleted", "vault_credential_id": "vcrd_011CZkZEMt8gZan2iYPQfSkw"}
```

Both ID fields name the removed credential, though `id` is deprecated and `vault_credential_id` is the field to read. This is the success response of Delete a Credential, a beta endpoint of the Claude API.